Teams that prefer to host their own MCP authorization server and still support Enterprise-Managed Authorization need software that takes an Identity Assertion JWT Authorization Grant (ID-JAG) and returns an access token for it. That exchange runs over the JWT bearer grant. One self-hosted server has had this on by default from v0.2.0 onward and is marked Available for the accepting role: AuthPlane.